# Sample approval policy for Agent Skills, with rationale

Enterprise admins can adapt these clauses when writing rules for Agent Skills. A Skill is a directory holding a `SKILL.md` file, plus any markdown files, scripts and resources that give Claude instructions.

**Clause 1. A Skill install is a production software install.** It gets the same rigor. *Rationale:* a malicious Skill can steer Claude into running arbitrary code, opening sensitive files, or transmitting data outside the organization. No Skill from an untrusted source ships without a full audit.

**Clause 2. Authorship earns no exemption.** The eight-step review checklist is completed before deployment whether a third party or an internal contributor wrote the Skill. Step one is reading the whole directory: `SKILL.md`, each markdown file it references, and all bundled scripts or resources.

**Clause 3. Automated scanning is enabled where it is available, and manual review continues.** *Rationale:* Skill content scanning, which Claude Enterprise organizations can turn on for custom Skills in claude.ai and Claude Cowork, checks for signs of malicious behavior. Those signs include hidden code execution, transfer of your data to an outside service, and instructions that tamper with Claude's safeguards. The scan complements the checklist and does not replace it.

**Clause 4. API deployments rest on the checklist and on version pinning.** *Rationale:* scanning does not cover the Claude API. A Skill uploaded through the Skills API (`/v1/skills`) is not scanned, and uploading it from the Claude Console changes nothing, because Console uploads count as Skills API uploads.